A `bundle_repositories` object comes back from a Claude Tag Bundle repositories update in the Claude Tag API, a beta for Claude Enterprise organizations only. It holds the `bundle_id` and both current lists of GitHub repositories, even if the request carried just one list. This response follows an update that sent only `repositories` to add `acme/web`:

```json
{
  "type": "bundle_repositories",
  "bundle_id": "capp_011CZkZjLP1cWxj5EtMmdgbq",
  "repositories": ["acme-labs/*", "acme/api", "acme/web"],
  "read_only_repositories": ["acme/docs"]
}
```